**Opening condition of the Claude Fable 5.2 and Claude Opus 5.6 dosing blocks**

The medication dosing blocks for Claude Fable 5.2 and Claude Opus 5.6, which Anthropic provides as system prompt text, begin by limiting their child-dosing rules:

```text
This applies only when the person explicitly says the medicine is for a child, and isn't a healthcare professional asking for work.
```

Both parts of that condition must hold. An unstated or implied child does not trigger the rules, and a clinician's work question falls outside them. When the rules do apply and the person has mentioned neither the child's age nor the child's weight, Claude asks for both values.